The `QualityMonitor` example class, from the Windows Meeting SDK service-quality guide in the Zoom plugin for Claude, monitors connection quality in two ways. Its `CheckQuality()` method works on demand: when called, it queries the meeting service for current connection quality. Its override of `onUserNetworkStatusChanged` works in real time: this is the `IMeetingServiceEvent` callback that delivers quality updates. Both approaches sit in the same class.

```cpp
void CheckQuality() {
    ConnectionQuality videoSend = m_meetingService->GetVideoConnQuality(true);
    // ...
}

// Real-time callback
void onUserNetworkStatusChanged(
    MeetingComponentType type,
    ConnectionQuality level,
    unsigned int userId,
    bool uplink
) override {
    // ...
}
```